Patches from the coding agent at a ferry-ticketing company arrive without tests, and reviewers add them by hand. The developer wants one rule added to the agent's standing instructions, plus a line in the setup log that confirms the result.

Claude Managed Agents keeps those instructions in the agent's system prompt, so the fix is an agent update. The Java SDK pattern, under the `client.beta()` namespace, uses `agent`, the object returned by `client.beta().agents().create(...)`:

```java
import com.anthropic.models.beta.agents.AgentUpdateParams;

var updatedAgent = client.beta().agents().update(agent.id(), AgentUpdateParams.builder()
    .version(agent.version())
    .system("You are a helpful coding agent. Always write tests.")
    .build());
System.out.println("New version: " + updatedAgent.version());
```

`.system(...)` carries the new prompt, and `.version(agent.version())` states the agent's current version. Each version of an agent is immutable, so this change produces a new version rather than editing the old one. `updatedAgent.version()` reports that new version for the log.